New model capabilities and experimental features can be reached before they join the standard Claude API, and the mechanism for that is the beta header. Desktop control through the computer use tool is one example. Claude Opus 4.7, Opus 4.6, Opus 4.5 and Sonnet 4.6 reach it with `computer-use-2025-11-24`, and Claude Haiku 4.5 with `computer-use-2025-01-24`. SDK users call the beta namespace and supply the value through `betas`, which is `Betas` in C# and Go, `.addBeta()` in Java and `.add_beta()` in Rust. In Python, the argument for Haiku 4.5 is:

```python
betas=["computer-use-2025-01-24"]
```